**Retrospective: three delays in our Enterprise Frontier Safeguards setup**

Our organization uses Claude Platform on AWS and has a Legacy Zero Data Retention (ZDR) arrangement. We set up Enterprise Frontier Safeguards (EFS, in beta) and lost time in three places.

**Delay 1: links opened the wrong organization.** An engineer followed a Claude Console link and landed in a different Anthropic organization, because each link opens in whichever one the browser is signed in to. The fix also supplies the Admin role that setup requires: in the AWS Console, go to the **Claude Platform on AWS** service page, select **Admin**, click **Sign in**, and follow links only after that.

**Delay 2: we asked for the policy exception late.** Our AWS organization uses resource control policies (RCPs) that block outside accounts, so Anthropic's AWS account needed an exception. We should have requested it early, while we were choosing the bucket's cloud account and region, both of which ought to be settled before setup starts.

**Delay 3: we tried to reuse a workspace.** The Claude Console does not let you select the **Enterprise Frontier Safeguards** card for an existing workspace on **Legacy ZDR**. The working order for us was to add the bucket, confirm that it passed **Test setup**, and then create a new workspace, selecting the card and picking our bucket under both storage settings during creation.

**Notes for other teams.** Had the card or bucket been unselectable, or had creation not finished, the next step was our Anthropic account team. An organization without Legacy ZDR reverses our order: it creates the workspace first, leaves the card unselected, and adds the bucket afterward.